**Q: Longtime .NET dev, new to MCP. How do I mark one of my methods as something the model can call, and where do I explain what its inputs mean?**

What you want is a tool, the Model Context Protocol (MCP) term for a function that the LLM can call with user approval. With the C# MCP SDK you declare it using attributes. Put `[McpServerTool, Description("...")]` on the method, and give each input parameter its own `[Description("...")]`. The forecast tool in the tutorial weather server shows the pattern:

```csharp
[McpServerTool, Description("Get weather forecast for a location.")]
public static async Task<string> GetForecast(
    HttpClient client,
    [Description("Latitude of the location.")] double latitude,
    [Description("Longitude of the location.")] double longitude)
```

The inputs `latitude` and `longitude` each carry a description, while the `HttpClient` parameter has none. The method sits in a class marked `[McpServerToolType]`.